A customer service manager at a subscription company wonders what happens to her phone queue if software assistants start calling on customers' behalf all day long. Aaron Dignan, VP of Product & AI at Rocket Money, addressed this from the caller's side in a Q&A with Anthropic. Rocket Money's product Rowan is a financial assistant built on Claude that users reach by text and that can cancel subscriptions and negotiate bills.

Dignan said that once Rowan takes action at scale, different possibilities open up. His example used a hypothetical volume: if the agent were going to call some company's line 30,000 times a day, at some point the best move would be to agree to handle it at the API layer, meaning directly between software systems, and to do the work programmatically on behalf of users. He described these spaces as "very tractable."